Claude for commerce's merchant agent supports the people running a store and has a backend interface of its own. Through it, the agent reaches your analytics, catalog, inventory, pricing, and campaign systems. Five skills cover its work: performance insights, inventory and operations, catalog and listings, pricing and promotions, and marketing campaigns. Claude for commerce is an open-source blueprint that also includes a shopping agent for customers.